Two partners in a small catering company have decided to buy Claude for the business. Luis already has a Pro account under his work email. Hana has never made an account. Either could handle the purchase, and neither knows which page to open.

Anthropic gives two ways to start a Claude Team plan, and both depend on a work email. If Luis does it, he goes to claude.ai/upgrade from his existing account. That route is open to Free, Pro, and Max accounts on a work email. If Hana does it, she signs up at claude.ai/login with her work email and chooses the Team plan. As Anthropic announced on July 16, 2026, new Team plans bought on claude.ai have a two-seat minimum in the locations where the Team plan is available, so two seats are enough for the partners to begin.